Despite a strict outbound policy on the subnet, a Kubernetes administrator finds that code in a session container can still reach `169.254.169.254`, the cloud metadata endpoint. His cluster runs Claude Code self-hosted environments (public beta on Team and Enterprise plans), whose runners execute model-directed code on the company's infrastructure.

The subnet rule missed it because subnet-level egress policies don't intercept link-local metadata traffic. Keeping sessions off the host's identity requires blocking their access to the endpoint, and the block has to live in the container itself. The measures for doing so are:

* IMDSv2 with a hop limit of one
* GKE Workload Identity with metadata concealment
* An explicit deny for `169.254.169.254` in the session container's network namespace

The block also applies to his wrapper script and lifecycle hooks, which share the container.